Data operations on a StoreConnect store's content, catalog, theme or configuration mean managing records and relationships, either with connected StoreConnect tools or with Salesforce data tooling; the StoreConnect Agent Skills plugin in the Claude marketplace assigns that to `sc-salesforce-manager`. Point-of-sale (POS) work goes to a different agent. Configuring or extending outlets, registers, payments, fulfillment, layouts, views, actions, printing, sync and hardware is the role of `sc-pos-developer`.